Appending the profile ID at the end of an indented JSON object looked harmless to an engineer on a university course-catalog team. The resulting hash of Anthropic's access record did not match.

Leaves in the Access Transparency transparency log (beta, Compliance API), the entries hashed for each event, use canonical JSON per RFC 8785. Object keys are sorted, insignificant whitespace is absent, and strings get minimal escaping. A leaf contains no numbers at all. An optional key takes its sorted place like any other, so `user_profile_id` lands after `type` and before `workspace_id`. The tail of such a leaf reads:

```
..."type":"anthropic_access","user_profile_id":"uprof_01H7Z9W1CEpdPaGUP2rbg1XD","workspace_id":"wrkspc_01PaGUP2rbg1XDh7Z9W1CEpd"}
```

With that key added to the 11 required ones, the version `0x02` JSON has 12 keys. Nested objects are sorted too, as in `{"email_address":null,"type":"anthropic_actor"}`.